A regional sales director sees a contact titled "VP of Finance" and assumes he must be the one who signs off on spending. He asks Claude to confirm the role this person plays in a deal.

The Common Room plugin's contact-research skill does not let a title settle it. A persona normally comes from Spark, Common Room's research read through `sparkSummary`, which assigns roles such as Champion or Economic Buyer. If `sparkSummary` is null but real activity exists, such as recent actions or website visits, the skill has Claude infer a persona from that activity and say that it is inferred. With neither Spark nor activity, the persona is Unknown. The skill's instruction is to "never guess one from title alone," so a finance title by itself yields Unknown.